**The endpoint 127.0.0.1:8201/mcp in commerce-agents**

Port 8201 on the loopback address, path `/mcp`, is where the merchant tools of anthropics/commerce-agents become available once the script below is running. Host and port have their own environment variables, `MERCHANT_MCP_HOST` and `MERCHANT_MCP_PORT`. The store and operator come from `MERCHANT_MCP_MERCHANT_ID` and `MERCHANT_MCP_OPERATOR`, and the last two settings are `MERCHANT_MCP_SESSION_ID` and `MERCHANT_MCP_MEMORY_FILE`. The process these variables configure is merchant-mcp-server.

```bash
python merchant-agent/managed-agents/merchant-mcp-server/merchant_mcp_server.py
```